The finance report at a web-hosting company shows each support ticket costing more since the help agent went from Claude Opus 4.8 to Claude Opus 5. Answer quality looks flat, and a manager proposes rolling back. The prompts were carried over untouched.

A prompt audit should come before that decision. Anthropic measured this same migration on a support-desk evaluation. Prompts written for Claude Opus 4.8 cost more per ticket on Claude Opus 5, with no change in accuracy. After an audit of the same prompts, Claude Opus 5 was cheaper than the unaudited version and also more accurate, a gain outside the noise.

The audit finds text written for a different model and proposes edits as a diff. In Claude Code it is one command:

```text
/claude-api prompt-audit
```

Those results come from Anthropic's evaluation, so the hosting team should compare cost and accuracy on its own tickets after applying the patch.